Publishing a document on the web is not a precondition for having Claude cite it. An onboarding guide stored under an internal ID can be labeled with that ID, for instance `kb://article-1234`, as long as the string is stable. Give it a descriptive name too, such as "New Hire Checklist". In the Claude API the ID goes in the `source` field and the name in the `title` field of a `search_result` block.

```json
"source": "kb://article-1234",
"title": "New Hire Checklist"
```